**Tool calls that run without a prompt in a Claude Desktop on 3P chat**

Not every tool call in Chat in Claude Desktop on third-party (3P) stops for approval. The built-in web search proceeds with no prompt, some read-only tools do likewise from version 20.3155.0, and a plugin's mod may bypass the prompt for a tool lacking a policy. Otherwise Chat follows the tool permissions and approvals that tasks use for managed MCP servers, which are the servers an administrator provisions through `managedMcpServers`.